An engineer at a logistics company depends on an open-source database driver and occasionally contributes small fixes to it. He would like the project to get free security scans from Anthropic's models and wonders whether he can sign it up himself.

Enrollment in OSS Scanner, Anthropic's opt-in scanning service for open-source projects, is done by core maintainers of eligible projects. The method is a pull request, a proposed change submitted for review, to the OSS Scanner repository on GitHub. As an occasional contributor, his practical step is to bring the service to the driver's core maintainers and ask one of them to open that pull request. The project must also be eligible. That is decided case by case, for projects with a critical impact on infrastructure and user security.